Three early actions can each block the link between a company's staff-use organization and the one carrying its customers' Claude traffic: requesting zero data retention (ZDR) for the staff organization, accepting terms with it, or using it to open Anthropic's Verification Portal. Hold off on all of them until the link is made. The restriction is part of getting the Enterprise Frontier Safeguards (EFS) beta for an internal organization.